A Claude Code plugin may need its server to push notifications, tool calls to return with low latency, collaborative editing, live updates and notifications, or data streamed in real time. The plugin-dev toolkit's reference on Model Context Protocol (MCP) server types groups all five of these needs as use cases for one type of server: WebSocket, which carries real-time communication in both directions.